**GPU jobs that keep running after everyone leaves**

Sunil pays by the hour for the machines behind his remote model-training service. His cleanup code releases a machine when Claude Code tells the service to stop, yet jobs keep running after teammates quit Claude Code for the night.

The service is a Model Context Protocol (MCP) server that runs training as tasks, and the stop signal is the `tasks/cancel` method. Claude Code sends `tasks/cancel`, for example, when Claude or the person stops the task while the server is connected. It doesn't send `tasks/cancel` on exit.

Quitting is therefore not a stop. A person can exit while a remote server's task runs and resume the session later, and Claude gets the result if the server still knows the task. Teammates who want a job ended should stop the task before exiting, and Sunil's cleanup can't rely on a cancel at exit.